**"This channel is open to more than one Slack workspace" is a notice**

Claude Tag's message "This channel is open to more than one Slack workspace, so Claude uses your organization's default settings here, not workspace- or channel-specific ones." is informational. Claude posts it in the thread and then answers the request. It shows up when the channel is shared across several Slack workspaces and each of them belongs to your Claude organization. Nothing is broken when it appears.